Guidance on MPP/x402 payments, OAuth, API-key use, ARD and MCP comes bundled with a set of You.com skills in one Claude marketplace plugin. Those skills handle finance, research, search, contents, and the discovery of integrations. On claude.com the plugin appears under the name You.com Agent Skills.